**We want to downgrade one repo in a Claude Tag Bundle from write to read-only. What does the request need?**

It needs both lists. The Update Bundle Repositories endpoint in Anthropic's beta organization API replaces a Bundle's list of GitHub repositories with write access, its list with read-only access, or both:

```
POST /v1/organizations/claude_tag/bundles/{bundle_id}/repositories
```

A list left out of the request is unchanged, and null or an empty list clears it. To move a repository from one list to the other, send the two lists together, with the repository removed from the write list and added to the read-only list. Any entry that a list does not already hold must be available to the organization.